**`CustomID` vs `Params`?**

*C#, Anthropic SDK, Message Batches. Each request has both. What goes in which?*

`CustomID` is a string label that you choose for the request, for example `"req-1"`. It reappears on the result as `item.CustomID`, which is how you tell results apart, since they can arrive in any order. `Params` carries the message itself: which model to use, the token limit and the conversation. Those two properties make up an entry in the `Requests` list of `BatchCreateParams`:

```csharp
Requests =
[
    new()
    {
        CustomID = "req-1",
        Params = new()
        {
            Model = "claude-opus-5-6",
            MaxTokens = 1024,
            Messages = [new UserMessageParam { Content = "Hello" }],
        },
    },
],
```

`Model`, `MaxTokens` and `Messages` sit inside `Params`, one level below the label.